**I figured every update request bumps the agent's version by one, so I count calls to predict the number. Safe?**

No, that count will drift. Claude Managed Agents (beta) creates a new agent version only when the configuration really changes. If your request leaves everything identical to the current version, it's treated as a no-op: nothing new is created, and the response returns the existing version. Read the number from the response instead, as in this Python example:

```python
updated_agent = client.beta.agents.update(
    agent.id,
    version=agent.version,
    system="You are a helpful coding agent. Always write tests.",
)

print(f"New version: {updated_agent.version}")
```

One exception to keep in mind: if you supply a `version` that isn't the agent's current one, you get a 409 error even when the fields you send already match the stored values.